A preserved-thinking migration report for a Claude API integration begins with its assumptions: scope, traffic classes, platform and model, enforcement status, and quality bar. Preserved thinking is the check that ties each `thinking` block to the conversation that produced it, on models such as Claude Fable 5.2 and Claude Haiku 5.5. After the assumptions comes the baseline, which has three measurements: the share of conversations with a break, the first-break turn as a median and a range, and the replayed-thinking coverage of the test slice.